Four features of Claude Desktop on third-party (3P) need hosts that an exported firewall allowlist may not contain. They are Import from claude.ai, **Sign in with Claude Console**, automatic plugin updates in local Code sessions, and the local Microsoft 365 connector. For each one that is in use, add its hosts to the corporate perimeter firewall yourself. The export that can lack them comes from the **Egress** section of the in-app configuration window, which builds its list from the app's current settings.